Draft pull requests and pull requests from forks never get an automatic review from Claude Code Review, but they can still be reviewed on request. Anyone with write access to the repository can ask for one directly on GitHub, and the Claude organization pays for the resulting review. The request is a comment on the pull request that reads `@claude review`.